**How to change an agent's tools mid-conversation without breaking preserved thinking**

On the Claude API, models such as Claude Fable 5.1 check that the conversation before a replayed `thinking` block is unchanged. The `tools` array counts. Adding or removing an entry after the first request is reported as `tool_set_changed`, with kind `tools_changed`. Late plugins, late MCP servers, disconnected providers and permission changes are the typical triggers.

1. **Start with the full set.** Put every tool that the conversation may need into the first request.

2. **Add a late tool as a deferred one.** Append its definition with `defer_loading: true`, which is safe while nothing references the tool. Then append a message with `role: "system"` that holds a `tool_addition` block announcing it. A regular tool must never be appended.

3. **Withdraw a tool without deleting it.** Its definition stays in `tools`, and a `tool_removal` block tells the model that it is withdrawn. Should a call to it still arrive, answer with an ordinary "not available" error.

4. **Check the beta before changing a definition.** With the `inline-tools-2026-09-15` beta, append a `tool_addition` that carries the new definition for the existing name. Without that beta, there is no append-only way to express a same-name change, and the changed text has to be offered under a new tool name.

Steps 2 to 4 use blocks that depend on mid-conversation `role: "system"` messages, which some models do not accept; Claude Sonnet 5 is one. For such a model, leave those messages out of its requests only, and put the tools still in force in its top-level `tools`. Keep the messages in the stored history, and send the full history again on a model that accepts them.